**Hook types for a blocking `PreSkillShellCommand` hook (Claude Code)**

A `PreSkillShellCommand` hook in Claude Code v2.1.332 or later runs before shell commands injected while a skill loads. If it has to block commands, use the `command`, `http`, or `mcp_tool` type and do not make it async, because an async hook can't block. Claude Code can't run a `prompt` or `agent` hook on this event. When one is configured, Claude Code blocks each command that the hook matches.